# Incomplete type versus abstract class in Zoom Windows SDK builds

The Zoom plugin for Claude, in its Windows Meeting SDK build-errors guide, covers two failures in which the compiler rejects the use of a class. One is repaired with an include and the other with method implementations.

| | Incomplete type | Abstract class |
|---|---|---|
| Message | "use of undefined type 'YUVRawDataI420'" or "incomplete type is not allowed" | C2259, "cannot instantiate abstract class" |
| What is missing | The full class definition | Implementations of pure virtual methods |
| Fix | Include `<zoom_sdk_raw_data_def.h>` | Implement all pure virtual methods |

In the first case the gap is in an SDK header. `rawdata/rawdata_renderer_interface.h` only forward-declares `YUVRawDataI420`, meaning that it names the class and does not define it. The definition lives in `zoom_sdk_raw_data_def.h`, and the guide says to include that file in the renderer delegate header. Its example header includes, in sequence, `<windows.h>`, `<cstdint>`, `<rawdata/rawdata_renderer_interface.h>` and `<zoom_sdk_raw_data_def.h>`.

In the second case the gap is in the developer's listener class. A pure virtual method is one that the SDK interface marks with `= 0`, and each needs an implementation. The compiler names the omissions, reporting for example that `IMeetingServiceEvent::onUserNetworkStatusChanged` or `IMeetingServiceEvent::onAppSignalPanelUpdated` "has no overrider".

The guide's way to obtain the complete list of methods has four steps. Open the SDK header, such as `meeting_service_interface.h`. Search for the interface class, such as `class IMeetingServiceEvent`. Look for all methods marked `= 0`, and then implement every single one. Such declarations look like this in the header:

```cpp
virtual void onMeetingStatusChanged(...) = 0;  // Must implement!
```